To make jsoncpp available to a Zoom Video SDK for Windows project, a developer clones https://github.com/Microsoft/vcpkg.git to `C:\vcpkg`, changes into that folder, and runs `.\bootstrap-vcpkg.bat` followed by `.\vcpkg integrate install`. The library itself comes from `.\vcpkg install jsoncpp:x64-windows`, and its header folder, `C:\vcpkg\packages\jsoncpp_x64-windows\include`, goes into Additional Include Directories. These steps are what the Build Errors Guide in the Zoom plugin prescribes when jsoncpp is absent or off the include path, a condition reported as `fatal error C1083: Cannot open include file: 'json/json.h'`.